An interpreter older than Python 3.10 falls short of what Anthropic's Claude customer support chatbot guide asks for, so check the version first. With 3.10 or a later release in place, add the `anthropic`, `streamlit` and `python-dotenv` packages:

```bash
pip install anthropic streamlit python-dotenv
```

The remaining requirement is a Claude API key, which goes in an environment variable named `ANTHROPIC_API_KEY`.